Getting a Zoom token for backend automation on your own account takes a client ID, a client secret and an account ID. The body `grant_type=account_credentials&account_id=$ZOOM_ACCOUNT_ID` is posted as `application/x-www-form-urlencoded` to the token URL, with the colon-joined, base64-encoded ID and secret as Basic auth. The partner-built Zoom plugin for Claude labels this the S2S token request in its OAuth runbook:

```bash
curl -X POST "https://zoom.us/oauth/token" \
  -H "Authorization: Basic $(printf '%s:%s' "$ZOOM_CLIENT_ID" "$ZOOM_CLIENT_SECRET" | base64)" \
  -H "Content-Type: application/x-www-form-urlencoded" \
  -d "grant_type=account_credentials&account_id=$ZOOM_ACCOUNT_ID"
```